**Self-check for operators: five questions on backups of self-hosted Claude Managed Agents**

**1. Both `migrate.database.url` and `database.url` are set in the Kubernetes server values file. Which one does a backup test use?**
It uses `migrate.database.url`. The `database.url` value is the fallback when the first isn't set. The string names the database and the role.

**2. How is the string edited?**
Remove any password, because the command asks for it. Point any certificate path at a local copy, and change the database to `<database>_restored`.

**3. Who creates the second database on Kubernetes, and how is it filled?**
A database administrator, connected to the `postgres` database, runs `CREATE DATABASE <database>_restored OWNER <role>;`. The load follows, with a `pg_restore` whose major version equals the database server's:

```bash
age -d -i cma-backup.agekey cma_server-<old-version>.dump.age \
  | PGSSLMODE=require pg_restore -d '<connection-string-for-restored-database>' --no-owner --exit-on-error
```

Never start a server on that database, and drop it when the test ends.

**4. What changes on Docker Compose?**
Creating and loading happen in one command, run from the Compose directory of the running stack. `$POSTGRES_USER` and `$POSTGRES_DB` stay as written, since the container provides their values:

```bash
docker compose exec -T postgres sh -c 'psql -U "$POSTGRES_USER" -d postgres \
    -c "DROP DATABASE IF EXISTS ${POSTGRES_DB}_restored" -c "CREATE DATABASE ${POSTGRES_DB}_restored"' \
  && age -d -i cma-backup.agekey cma_server-<old-version>.dump.age \
  | docker compose exec -T postgres sh -c 'pg_restore -U "$POSTGRES_USER" -d "${POSTGRES_DB}_restored" --no-owner --exit-on-error'
```

On both platforms, the two file names stand for the paths of your backup key and backup.

**5. After a real restore of a deployment that uses the Files API, how do you learn which files lost their contents?**
Run `cma-server files audit`, following the documentation in the new release's archive.